The `ssh\ppk-keys` folder, inside Claude Desktop's application-data directory on Windows, holds the OpenSSH-format copies that Claude Desktop 18.35363.0 or later makes of PuTTY `.ppk` keys for SSH remote sessions. A copy stays there for as long as a saved connection names the `.ppk` file. Access is limited to the user, SYSTEM, and Administrators. When the key has a passphrase, that same passphrase encrypts the copy; a key without one yields an unencrypted copy.